**Questions and answers before releasing HD video with a Zoom web SDK**

*Which practices should a release review cover?*
The HD video resolution guide in the Zoom plugin for Claude, a partner-built plugin in the anthropics/knowledge-work-plugins repository, lists five. They are correct container sizing, window resize handling, a SharedArrayBuffer support check, a limit on concurrent HD streams, and a 16:9 aspect ratio.

*What does the SharedArrayBuffer check look for?*
SharedArrayBuffer is a browser feature that the guide requires for sending 720p video. The guide tests two conditions. If `typeof SharedArrayBuffer` is `'undefined'`, HD features are limited. If `crossOriginIsolated` is false, SharedArrayBuffer may not work.

*Why might HD that worked in development fail after deployment?*
The guide's troubleshooting table blames different CORS headers, and its fix is to verify the production headers.

*What explains 720p working when 1080p does not?*
Only one 1080p stream is allowed, according to the same table, so the step to take is checking the concurrent streams.

*How is the 16:9 ratio kept in CSS?*
The container is relatively positioned, takes 100% width and has `padding-bottom: 56.25%`. The `canvas` or `video` element inside it is absolutely positioned at top 0 and left 0, with width and height of 100%:

```css
.video-container {
  position: relative;
  width: 100%;
  padding-bottom: 56.25%; /* 16:9 aspect ratio */
}

.video-container canvas,
.video-container video {
  position: absolute;
  top: 0;
  left: 0;
  width: 100%;
  height: 100%;
}
```